**Q: A freelancer joins our Slack channel as a guest. Is there something between Claude Tag answering fully and going silent?**

Yes, the `channel_only` guest policy. The `guest_policy` setting governs everyone in the channel for as long as a Slack guest is in it, and it has three values:

* `{"type": "allow"}` (**Full access** in claude.ai): Claude answers.
* `{"type": "restrict"}` (**Restrict**): Claude doesn't answer.
* `{"type": "channel_only"}` (**Channel only**): Claude answers using only the Bundles attached to the channel itself.

Your own staff get the same limited answers while the freelancer is there. Not every organization has `channel_only`, and setting it where it's unavailable returns `400`. The Claude Tag API is in beta for Claude Enterprise organizations only.